**Q: Route target for our Claude Enterprise MCP tunnel: `http://` or `https://`? Does it matter when the connector URL is HTTPS anyway?**

It matters for the last hop. A route is the entry in the tunnel stack that points to a Model Context Protocol (MCP) server's internal URL, and that URL can be HTTP or HTTPS. TLS encrypts each request from Anthropic as far as the proxy, `mcp-proxy`, which decrypts it. With an `http://` route, traffic between the proxy and the MCP server travels unencrypted.

An HTTPS connector URL such as `https://docs.abc123.tunnel.anthropic.com/mcp` therefore doesn't tell you how that internal hop is carried. Look at the scheme of the route's target URL instead.